A nurse educator named Hannah started copying her completed course titles from anthropic.skilljar.com into a spreadsheet, planning to retake them all on Claude Academy. She can skip that work, because Academy can import her Skilljar history. The requirement is that she sign in to Academy with a Claude account whose email matches the one she used on anthropic.skilljar.com. If she has no Claude account under that address, she can create a free one. Once signed in, she uses the "Import your Skilljar progress" banner on the Your learning page, or the same option in Settings. She should do it before the old site closes in early December.